**`data` in the Get Per-User Cost response**

The `data` array returned by `GET /v1/organizations/analytics/user_cost_report`, a legacy report for Claude Enterprise organizations, holds one page of `BetaAnalyticsCostUsersItem` rows. They are ranked by the `order_by` metric in the `order` direction. Each user normally gets one row, but `group_by[]` or `bucket_width` can break a user's cost into several. Rows produced by the `cost_type` or `token_type` breakdowns stay adjacent and are ranked together as one unit.

```bash
curl -G https://api.anthropic.com/v1/organizations/analytics/user_cost_report \
    -H 'anthropic-version: 2026-10-21' \
    -H "Authorization: Bearer $ANTHROPIC_API_KEY" \
    -d 'starting_at=2026-09-01T00:00:00Z' \
    -d 'order_by=list_amount' \
    -d 'order=desc'
```